`caption-message` and `caption-enable` are the two Zoom Video SDK for Web events that the Zoom plugin's React `LiveTranscription` example listens to. The first delivers transcription text and the second reports whether captions are on. A `useEffect` registers `handleCaption` and `handleEnable` with `client.on`, and its cleanup function passes the same handler references to `client.off`. The dependency array of this effect is `[client, transcriptionClient, interimMap]`.

```typescript
client.on('caption-message', handleCaption);
client.on('caption-enable', handleEnable);

return () => {
  client.off('caption-message', handleCaption);
  client.off('caption-enable', handleEnable);
};
```